Reusing the bucket that holds encrypted Sealed Safety Data for Safety Cases and readable Transcripts is possible on Claude Platform under the Enterprise Frontier Safeguards beta, with a check first. If it's a Google Cloud Storage bucket, look at the Data retention page, because you can select the bucket only when that page shows the setting. If it's an Amazon S3 bucket, it qualifies only when it can receive Transcripts and Safety Cases. The choice needn't be made during the first save. The setting where you select the bucket is **Safety Case and Transcript storage**.